A Worked Example of a Vouch Run

Suppose a project built with Vouch, a plugin in the Claude plugin marketplace, has a pipeline.md file describing three stages: the first invokes a tool, the second makes an LLM call, and the third performs a computation. Here is how the plugin's components would handle it.

vouch-run executes the pipeline. It runs the three stages one after another, debits the budget per stage, and spawns the vouch-stage subagent to do each stage's work.

For the first stage, vouch-stage reads that stage's description from pipeline.md, sees that a tool invocation is required, runs it, and writes the result as JSON. It executes one stage at a time, so the same pattern applies to the LLM call and the computation.

Now assume the second stage yields Claim objects. vouch-run can optionally call vouch-adversary on them. The adversary checks the list against one or more of its verification modes, which are source, contradiction, cross_reference and temporal, and hands back the same claims with verdicts, confidence_delta and quotes attached.

At any point during this run or after it, vouch-status can print its compact dashboard. It would show how far the current run has progressed, the phase breakdown, the last N runs, the balance of the budget and the latest adversary survival rate.